Owen's AWS account has been granted two Claude models on Amazon Bedrock's Mantle endpoint, but his developers use several others. He considers running two gateways and telling people which to pick.

One Claude apps gateway is enough. A `mantle` upstream has a required `models` field that lists the models the account has been granted on Mantle, named as clients send them. Only those go to Mantle, and every other model skips to the next upstream, so a `bedrock` upstream listed behind it serves the rest:

```yaml
upstreams:
  - provider: mantle
    region: us-east-1
    models: [claude-opus-4-7, claude-haiku-4-5]   # required
    auth: {}                           # AWS default credential chain
  - provider: bedrock
    region: us-east-1
    auth: {}
```

Every replica needs Claude Code v2.1.283 or later. The gateway refuses to start if any `bedrock` upstream sets `guardrail` while `mantle` is listed.